# How to create a Claude Code cloud scheduled task in the dialog

These steps set up a cloud scheduled task (formerly a routine), which runs a saved prompt in a Claude Code cloud session. The feature is in research preview on Pro, Max, Ultra, Team, and Enterprise plans. On Team and Enterprise plans, the **Scheduled tasks** toggle at **Organization settings > Capabilities > Remote sessions** must be on.

1. **Open the dialog.** Visit claude.ai/code/routines, or click **Scheduled** in the Desktop app's **Code** tab, where it sits in the sidebar, the sidebar's **More** menu, or the tabs in **Your library**. Click **New task** or **New**. Choose **Cloud** if the Desktop app offers **Local** and **Cloud**, and choose **Set up manually** if a menu lists that option.
2. **Name the task and write the prompt.** Spend the most effort here. Claude runs this text autonomously each time, so it has to stand alone, spell out the work, and define success.
3. **Choose how the task starts.** The **Trigger** row offers **Schedule** (a preset frequency for recurring runs), **GitHub event** (a repository, an event, and optional filters), and **API**. The **+** at the end of the row adds further triggers.
4. **Select GitHub repositories.** Use the **Repository** row below **Trigger**, or expand **Advanced settings** and look on the **General** tab if the row is missing. One or several can be chosen. Every run starts by cloning them, and Claude puts its changes on branches prefixed with `claude/`.
5. **Check the remaining settings.** Review the cloud environment, the model, and the connectors.
6. **Click Create.** The dialog closes and the task's detail page opens. The task waits until one of its triggers matches, unless you click **Run now** on that page to start a run at once.